Two engineers on a fantasy-football advice site disagreed about a design change. One wanted subscribers to see a recap of how Claude weighed each lineup. The other objected that showing it would raise costs, and that keeping it hidden was the cheaper default.

Cost doesn't decide this question. Thinking on the Claude API, the reasoning Claude does before answering, has a `display` setting that governs how much of that reasoning a response shows, and the bill is identical for every `display` value. The thinking tokens are charged as output tokens whether they are shown or hidden, and writing the summary has no charge.

The team can pick `display` on what serves readers. To spend less, they need a control that reduces the thinking itself, such as a lower effort level, compared on their own prompts because hard tasks can lose quality.